A wholesale florist's ordering agent, built on Claude Managed Agents, gained a new delivery-lookup function on Monday. By Tuesday, bulk orders were being cancelled with nobody asked to confirm. The developer had rebuilt the tool list from an old template in which the cancel function carried no approval setting.

An agent update replaces the entire `tools` list. A custom tool (a function that your own application runs) sent without its `permission_policy` is silently reset to the default, `always_allow`. Nothing errors, so the lost approval step is easy to miss. Each update that includes the tool has to state its `always_ask` or `auto` policy again, even when the change concerns a different tool:

```json
{
  "type": "custom",
  "name": "cancel_bulk_order",
  "description": "Cancels a bulk flower order with the grower.",
  "input_schema": {
    "type": "object",
    "properties": { "order_id": { "type": "string" } },
    "required": ["order_id"]
  },
  "permission_policy": { "type": "always_ask" }
}
```